A manufacturer's parts-catalog pipeline runs inside a VPC, a virtual private network in AWS. The network engineer already links that VPC to other services with AWS's own private connectivity and wants the new Claude-powered description writer wired the same way. She doubts that this is possible, since Anthropic rather than AWS operates the service.

Claude Platform on AWS supports AWS PrivateLink for connecting a VPC to the Claude Platform on AWS endpoint. Anthropic's role as operator does not rule this out: the models run on Anthropic-managed infrastructure, and PrivateLink is still a supported way to reach them from the VPC.

Her plan can therefore use PrivateLink for the network connection. The pipeline authenticates with one of the platform's two methods, AWS IAM (SigV4) or a Claude Platform on AWS API key.